Before Claude sees anything, a property-management app pushes every attachment through a home-made converter that turns it into CSV. It copes with rent spreadsheets but chokes on utility feeds, inspection photos and the handyman's plain-text notes.

Much of that converter is unnecessary with the code execution tool on the Claude API. The tool's Python environment can process a range of file types uploaded through the Files API, including:

- data formats: CSV, Excel (.xlsx and .xls), JSON and XML
- images: JPEG, PNG, GIF and WebP
- text files: .txt, .md, .py and others

The app uploads each attachment in its original form, for example `client.files.upload(file=Path("rent.xlsx"))` in the Python SDK, and points to it from the user message with a `container_upload` block carrying the file's ID. The request also needs the tool itself, such as `code_execution_20250825`. Parsing relies on the container's pre-installed libraries, since the container has no internet access.